You edited a field on one of the app's tabs, moved on without saving, and now publishing is refused. That is one of two Claude Console conditions that hold back a Sign in with Claude OAuth app (beta): every change on its tabs has to be saved first. The other depends on where you're working. The Console sends an app for review from only one workspace in your organization, the default workspace.